**Cloud recording from a Linux bot on the Zoom Video SDK. What's the sequence?**

Get the Recording Helper, check permission, then start. The Zoom plugin's singleton-hierarchy guide in anthropics/knowledge-work-plugins has you call `startCloudRecording()` only after `canStartRecording()` returns `ZoomVideoSDKErrors_Success`:

```cpp
IZoomVideoSDKRecordingHelper* rec = video_sdk_obj->getRecordingHelper();

ZoomVideoSDKErrors canRecord = rec->canStartRecording();
if (canRecord == ZoomVideoSDKErrors_Success) {
    rec->startCloudRecording();
}

rec->pauseCloudRecording();
rec->resumeCloudRecording();
rec->stopCloudRecording();

bool isRecording = rec->isCloudRecording();
```

The same `IZoomVideoSDKRecordingHelper` pauses, resumes and stops the recording, and `isCloudRecording()` returns a boolean for its current state. To receive recording status, implement `onCloudRecordingStatus()` in your delegate, which is where the SDK delivers event callbacks.